**Q: WhatsApp messages failing. Which skill in Automations.app's Claude plugin helps?**

Use `whatsapp-deliverability-and-quality`. It belongs to WhatsApp Business Skills, a plugin by Automations.app in the Claude marketplace for planning and optimizing WhatsApp Business messaging. The listing presents this skill as a diagnostic one, and message failures are the first thing it names. Four other targets of diagnosis appear alongside them: quality issues, status gaps, templates and sender-health changes. A business that sees failed messages together with a shift in its sender health, for example, has two symptoms that both fall within what Automations.app says the skill diagnoses.